A crop-advice service for farmers finds two storage choices on its workspace settings page and wonders whether filling in the first one is enough.

The page is the workspace's **Data retention** page in the Claude Console, and the choices belong to customer-owned storage in the Enterprise Frontier Safeguards (EFS) beta. **Sealed Safety Data storage** is where the Amazon S3 bucket is selected first. What to do with **Safety Case and Transcript storage** depends on the platform.

On Claude Platform on AWS, select the bucket there as well. On Claude Platform, the setting is optional, and the bucket can be selected only if it can receive Transcripts and Safety Cases. Leaving it empty on Claude Platform has a consequence: the team then gets Safety Cases only if its organization has access to the Safety Cases API. The service checks for that access before skipping the field.